**`version` query parameter of Get Agent**

`version` is an optional query parameter on Get Agent (`GET /v1/agents/{agent_id}`), the beta Managed Agents endpoint of the Claude API. It is a number in int32 format that selects which version of the agent comes back. When `version` is left out, the endpoint returns the most recent version. When it is supplied, it must be at least 1.

```
GET /v1/agents/agent_011CZkYpogX7uDKUyvBTophP?version=1
```